**Q: I thought `inputRequests` in MCP was only for elicitation. Do sampling requests need a separate round trip?**

One map can carry both. The example in MCP proposal SEP-2322 (created 2026-02-03) puts an elicitation request, `"github_login"`, beside a sampling request, `"capital_of_france"`. The sampling entry looks like this:

```json5
"capital_of_france": {
  "method": "sampling/createMessage",
  "params": {
    "messages": [
      {
        "role": "user",
        "content": { "type": "text", "text": "What is the capital of France?" }
      }
    ],
    "modelPreferences": {
      "hints": [{ "name": "claude-3-sonnet" }],
      "intelligencePriority": 0.8,
      "speedPriority": 0.5
    },
    "systemPrompt": "You are a helpful assistant.",
    "maxTokens": 100
  }
}
```

In `inputResponses`, the client replies under the same key with a `CreateMessageResult`:

```json5
"capital_of_france": {
  "role": "assistant",
  "content": { "type": "text", "text": "The capital of France is Paris." },
  "model": "claude-3-sonnet-20240307",
  "stopReason": "endTurn"
}
```

SEP-2322 is Final and preserved as a historical record; the current MCP specification is authoritative.